Receiving Claude Sonnet 5.5's summarized thinking and its answer as a stream of events requires no new extended thinking settings. The `thinking` and `output_config` arguments that work in a non-streaming `client.messages.create` call carry over unchanged. What differs in the Anthropic Python SDK is the method, `client.messages.stream`, which is used as a `with` block whose `stream` object you iterate over:

```python
with client.messages.stream(
    model="claude-sonnet-5-5",
    max_tokens=16000,
    thinking={"type": "adaptive", "display": "summarized"},
    output_config={"effort": "xhigh"},
    messages=[{"role": "user", "content": "Solve this scheduling puzzle: ..."}],
) as stream:
    for event in stream:
        if event.type == "content_block_start":
            print(f"Starting {event.content_block.type} block")
```